**Why make me send an extra header for thinking titles? Setting the parameter seems like it should be enough.**

The header is how you reach a feature that hasn't joined the standard Claude API yet. Beta headers open up experimental features and new model capabilities ahead of that point, and thinking titles, the short progress lines that stream during Claude's reasoning, are one such beta feature. Their header is `thinking-display-titles-2026-12-01`.

So the two pieces do separate jobs on a streamed Messages API request. The header grants access to the beta, while `thinking.display` set to `"titles"` selects the behavior. In the Python SDK they sit side by side:

```python
betas=["thinking-display-titles-2026-12-01"],
thinking={"type": "adaptive", "display": "titles"},
```

Send `"titles"` with no header and the API returns a 400 error.